How a discounted cash flow value per share shifts with WACC and the terminal growth rate is shown as a colored grid: green marks higher values, yellow the middle and red the lower ones, with a source line beneath. In the sample table, rows span WACC of 8.0% to 12.0%, columns span terminal growth of 2.0% to 4.0%, and values range from $39 to $66. This two-way heat map is the required, critical format for DCF sensitivity in the report template of the initiating-coverage skill, in the equity-research plugin of Anthropic's anthropics/financial-services GitHub repository.